**What a role controls in Claude for Government**

A **role** in Claude for Government determines what a person can do in the admin portal, and nothing beyond that. Giving someone a different role does not change which Claude models are available to them, nor does it raise or lower how much they can use those models. Model access and usage amounts belong to a separate setting on the user, the seat tier.